**529, "redemption temporarily unavailable." Is my credit token burned?**

No, the token is kept. In fallback credit, the Claude API beta behind `fallback-credit-2026-07-01`, the token from a refusal gets a retry on another model billed at cache read prices. A 529 error saying that redemption is temporarily unavailable leaves the token intact, and the SDK retries that error itself.

Do not answer it by moving to a simpler retry, and especially not by resending without the token, because that gives up the credit and is billed at the normal price. Stepping down is reserved for 400 errors. In the Python SDK, that means the step-down loop catches `anthropic.BadRequestError` and nothing broader.